# Worked example: rescheduling a daily report deployment and reading the result

A Claude Managed Agents deployment named "Daily order report" should run at 9:00 Los Angeles time, Monday to Friday. One call to the Claude API's beta Update Deployment endpoint makes the change:

```bash
curl https://api.anthropic.com/v1/deployments/$DEPLOYMENT_ID \
    -H 'Content-Type: application/json' \
    -H 'anthropic-version: 2026-10-21' \
    -H 'anthropic-beta: managed-agents-2026-04-01' \
    -H "Authorization: Bearer $ANTHROPIC_API_KEY" \
    -d '{"schedule": {"expression": "0 9 * * 1-5", "timezone": "America/Los_Angeles", "type": "cron"}}'
```

An excerpt of the 200 response:

```json
{
  "name": "Daily order report",
  "description": "Compiles yesterday's orders into a report every weekday morning.",
  "environment_id": "env_011CZkZ9X2dpNyB7HsEFoRfW",
  "schedule": {
    "expression": "0 9 * * 1-5",
    "timezone": "America/Los_Angeles",
    "type": "cron",
    "last_run_at": "2026-03-16T16:00:09Z",
    "upcoming_runs_at": ["2026-03-17T16:00:00Z", "2026-03-18T16:00:00Z"]
  },
  "budget": {
    "max_list_cost": {"amount": "2500", "currency": "USD"},
    "type": "limit"
  }
}
```

**Schedule.** Besides the three values that were sent, this response reports `last_run_at` and `upcoming_runs_at`.

**Budget.** The spend ceiling has type `limit` and a `max_list_cost`. Its amount is a string in cents, so "2500" with currency USD means $25, not $2,500.

**Name.** It was not in the request and is unchanged. A later rename must use a non-empty value of at most 256 characters, and the name cannot be cleared.

**Environment.** `environment_id` identifies the environment in which sessions run. It can be switched to another ID of up to 128 characters but cannot be cleared.

**Description.** Of these three text fields, only this one can be removed. It holds up to 2048 characters, and either of these bodies clears it:

```json
{"description": ""}
```

```json
{"description": null}
```